`always_allow`, `always_ask` and `auto` make up the set of permission policy types in Claude Managed Agents. The third of these, `auto`, has three outcomes. Configuration is available per tool, so the policy type is chosen for individual tools. Permission policies reach custom tools too, which are the tools that a developer defines alongside the built-in toolset.